**Thirteen models that can run a dream**

Every dream in Claude Managed Agents names a model. That model does the dream's work of reviewing past session transcripts and an agent's memory store, merging duplicates, replacing stale entries and surfacing new insights in a new output store. Because dreams are a research preview limited to select models, the `model` value must come from this set:

| Family | Supported versions | Model IDs |
| --- | --- | --- |
| Claude Fable | 5.2, 5.1, 5 | `claude-fable-5-2`, `claude-fable-5-1`, `claude-fable-5` |
| Claude Opus | 5.6, 5.5, 5, 4.8, 4.7 | `claude-opus-5-6`, `claude-opus-5-5`, `claude-opus-5`, `claude-opus-4-8`, `claude-opus-4-7` |
| Claude Sonnet | 5.6, 5.5, 5, 4.6 | `claude-sonnet-5-6`, `claude-sonnet-5-5`, `claude-sonnet-5`, `claude-sonnet-4-6` |
| Claude Haiku | 5.5 | `claude-haiku-5-5` |

The 4.x generation is represented by exactly three entries: Opus 4.8, Opus 4.7 and Sonnet 4.6. Haiku appears in one version only.

Model choice sets the price per token, since a dream is billed at the selected model's standard API token rates. The inputs set the volume: spending rises in a roughly linear way with the count of input sessions and with their length. These two levers suggest a cautious order of work. A developer begins with a handful of sessions, examines the output store, and enlarges the batch once the curation is good enough. The input store is never modified, so an unsatisfying output can be discarded and the same inputs tried with another supported model.